# Recipe: updating an Agent Skill after an API version is retired

Use this recipe when an Agent Skill (instructions in `SKILL.md` that Claude follows) describes a service that has moved from v1 to v2. The host `api.example.com` is a placeholder.

**1. Delete anything conditioned on a date.** Lines like these are time-sensitive and will become wrong:

```markdown
If you're doing this before August 2025, use the old API.
After August 2025, use the new API.
```

**2. Write the present method as a plain statement,** and put the retired version below it under its own heading:

```markdown
## Current method

Use the v2 API endpoint: `api.example.com/v2/messages`

## Old patterns

<details>
<summary>Legacy v1 API (deprecated 2025-08)</summary>

The v1 API used: `api.example.com/v1/messages`

This endpoint is no longer supported.
</details>
```

The first heading names only v2. The `<details>` block holds the v1 address, a summary line that carries the deprecation label, and a statement that support has ended. A date still appears, but it labels history and does not decide which instruction applies. This layout supplies historical context while the main content stays uncluttered.

**3. Unify the vocabulary while you are editing.** If you settle on "API endpoint", search for "URL", "API route" and "path" used with the same meaning and replace them. Do the same for "box", "element" or "control" standing in for "field", and for "pull", "get" or "retrieve" standing in for "extract". Consistent terms make the instructions easier for Claude to parse and follow.